`hire-someone` is the skill in the SuperMe plugin that is meant for when the user is hiring. SuperMe's listing in the Claude marketplace says a casual question is sufficient and offers four examples: "what do I look for in a first salesperson", "interview questions for a senior PM", "two finalists, can't decide" and "contractor or full-time".